Setting up a project, reviewing the current change, reporting quality metrics, managing accumulated knowledge, querying a knowledge graph and sending feedback to the plugin's team are six jobs handled by six components. In that order, the components are `init`, `analyze`, `insights`, `learn`, `memory` and `feedback`. All six are included in Verity by Codacy, a Claude marketplace plugin described as a pair programmer for coding agents.